**Writing a numbered list to my agent from the terminal, and only item 1 got sent. Help?**

*So I'm attached to a Managed Agents session through `ant beta:sessions connect`, I type the first step, press Enter for the next line like in any editor, and off it goes.*

In that terminal view, Enter means submit: whatever is on the input line is sent to the session as a `user.message` event. Two key combinations insert a newline without sending, Alt+Enter and Ctrl+J. Either one works.

For your list, type the first item, press Alt+Enter or Ctrl+J, type the next item, and repeat. Press plain Enter once at the end, and the whole list goes out as a single message.